A technology reporter is writing a profile of an AI search company and needs to know two things: how long it has let users search with one particular vendor's models, and whether it kept up when that vendor released newer ones.

For Perplexity, Anthropic's customer story answers both questions. It says Perplexity, a conversational answer engine founded in 2022, had offered Claude models for users to power their searches since the product's launch. As for keeping current, the story reports that when new Claude models came to market, Perplexity quickly updated its AI workflows to bring in the latest ones, and it names Claude 3.5 Sonnet as one of the models integrated this way. The reporter can attribute both points to Anthropic's account.